**Why a piped Claude Code install failed on the security approval dialog**

The dialog in which a user approves changes to an organization's server-managed settings requires a terminal on stdin. A piped install such as `curl -fsSL https://claude.ai/install.sh | bash` supplies the pipe as stdin instead. Claude Code versions earlier than 2.1.246 attempted to open this security approval dialog during `claude install` whenever the settings had changes that needed approval. With no terminal to read from, the install failed with an error containing `Raw mode is not supported`.